**Q: I recorded my Claude API latency last week. Can I run the new version today and compare against that number?**

That comparison isn't fair, because latency varies with traffic load and time of day, so last week's figure is not a valid baseline. Time the current setup and the changed setup together in one run. Give both the same tasks, and interleave them so that requests from the two versions alternate instead of running as two separate blocks. Send them from a client that sees what production sees, and make sure the prompt cache is warm. With those conditions met (same run, same tasks, interleaved, production-like client, warm cache), you are comparing the two versions on equal terms.